Entries typed `thinking_mismatch_allowed` mark thinking blocks that failed the preserved-thinking prefix check although the Claude Messages API request got no error. The prefix check compares the replayed conversation with the one that produced the block. Such a block went to the model unchanged and was billed. The entry appears in `input_transformations` (beta header `thinking-binding-controls-2026-08-01`), carries a `path`, and always has the reason `prefix_binding_mismatch`. Claude Fable 5.1 with `prefix_mismatch_behavior` unset is one case where this can occur. Each thinking block positioned after the edit receives its own entry.